`inflation_curve` supports the real rate decomposition step of the `/macro-rates` command in the LSEG Financial Analytics Plugin. The command tells Claude to call this tool for the currency mapped from the user's country, first to search and then to calculate. Claude computes the real rate at key tenors (maturities) as the nominal yield minus breakeven inflation, and assesses whether real rates are accommodative or restrictive.